HTTP `500` on an older Files API file has a known cause on a self-hosted Claude Managed Agents server: the file store was moved away from a directory. Files stay in their first store, and those in an earlier directory return this error while the server uses a different store. The fix is to change the server back to that earlier directory, which is why it must be kept. An earlier bucket doesn't need this step if the server still has access to it. The Files API is in preview on self-hosted servers.